The owner of a small fabrication shop has no live links between Claude and his business software. All he has is a folder where spreadsheets land each night, and he wonders whether that is enough for an automatic morning report.

It is. The morning-plant-pulse skill in the Claude for Manufacturing plugin requires no connectors and runs on the export folder alone. It reads planning, production and maintenance exports, in CSV or XLSX form, from the M365 export folder.

Connectors add to this where they exist. From a connected ERP, either NetSuite or Infor M3, the skill reads standard cost and open work orders. Maintenance work orders in progress come from a connector to the CMMS, the plant's maintenance system, or else from the maintenance export. The owner can start with his folder as it is.